**How to link, review and disconnect retail accounts with Subtotal: For Shoppers**

These steps cover account management in Subtotal: For Shoppers, a Claude marketplace plugin for working with your own retail purchase history.

1. **Sign in.** Use your email to sign in to Subtotal. The alternative is to sign in with a retail account, which gives you read-only access to that one store.

2. **Link a retail account.** Ask Claude to link an account at a retailer, for example Walmart, Target or Amazon. Claude responds with a secure Subtotal Link, and you complete the retailer sign-in yourself. According to the plugin's listing, your retailer password is never seen by Claude, and Claude is unable to place orders.

3. **Review what is linked.** Ask to see your linked accounts. The plugin shows the accounts along with the brands that receive purchases from each one.

4. **Change what is shared.** Two actions are available here. You can stop a brand from receiving an account's purchases, or you can disconnect an account.

5. **Confirm the change.** The listing says that Claude asks you to confirm before it stops a brand's access or disconnects an account, so expect that question ahead of either action.

Steps 3 and 4 fit together: the review tells you which brands receive purchases from a given account, and that is the information you need when choosing a brand to stop.